A laundromat franchise runs a Go service that answers machine-outage messages with Claude. Its environment defines `ANTHROPIC_API_KEY` and `ANTHROPIC_CUSTOM_HEADERS`, but the custom headers never appeared on requests, so a developer added them in code as a workaround.

Go SDK v1 explains the gap. It read `ANTHROPIC_CUSTOM_HEADERS` and `ANTHROPIC_WEBHOOK_SIGNING_KEY` only when neither the environment nor a profile on disk held a credential. Here the exported key meant that both were skipped.

In Go SDK v2, the two variables apply to every client that `anthropic.NewClient` builds, wherever its credential comes from. The hand-written headers can be removed if the variable holds the same values. Review both variables on each host before upgrading, since a stale value that v1 never read starts to take effect.